Four kinds of checks stand between a Claude skill folder and its distributable .skill file. One looks at the YAML frontmatter's format and required fields. Another examines naming conventions along with directory structure. A third assesses how complete the description is and its quality, and the last reviews file organization and references to resources. They run automatically, ahead of packaging, whenever this command is used:

```bash
scripts/package_skill.py <path/to/skill-folder>
```

The script, `package_skill.py`, comes from the skill-creator skill in Anthropic's GitHub repository anthropics/financial-services.